A facilities team built a small in-house model that forecasts warehouse energy use. The company's lawyer suspects that it needs no full review, but he would like something on file if an auditor or colleague raises it next year.

The `aia-generation` skill in the ai-governance-legal plugin of Anthropic's anthropics/claude-for-legal repository handles this case in Step 0. It checks the company's house trigger and five standing questions: decisions affecting a person, personal data, customer-facing use, a third-party model with the company as deployer, and an elevated or high governance tier. If none applies and the house trigger is not met, the skill tells Claude to say:

> "Doesn't look like this needs a full impact assessment. Here's a one-paragraph record for the file explaining why — in case anyone asks later."

The lawyer gets that paragraph instead of a full AI impact assessment.